Two tools on, all others off: what does a whole Messages API request look like for that goal? With Claude's MCP connector (beta), which calls remote Model Context Protocol (MCP) servers, the body has five top-level fields in the current format.

```json
{
  "model": "claude-opus-5-6",
  "max_tokens": 1000,
  "messages": [{"role": "user", "content": "What tools do you have available?"}],
  "mcp_servers": [
    {"type": "url", "url": "https://mcp.example.com/sse",
     "name": "example-mcp", "authorization_token": "YOUR_TOKEN"}
  ],
  "tools": [
    {"type": "mcp_toolset", "mcp_server_name": "example-mcp",
     "default_config": {"enabled": false},
     "configs": {"tool1": {"enabled": true}, "tool2": {"enabled": true}}}
  ]
}
```

The restriction comes from the last object, which disables the server's tools by default and names two exceptions. That object is called an MCPToolset.